**The Everyone else configuration and organization-wide marketplaces**

**Everyone else** is the catch-all configuration that exists when an organization gives groups different server-managed Claude Code settings in the claude.ai admin console. It matters for plugin marketplaces, the catalogs plugins are installed from: when a marketplace is added for the whole organization, claude.ai checks it against the `strictKnownMarketplaces` allowlist held in **Everyone else**.